The head of internal tools at a logistics firm has a practical question: where should staff go to hand work to an AI agent, and how do teammates see the results?

Rakuten answered it by connecting agents built on Claude Managed Agents to three places: Slack, Microsoft Teams and the company's own Kanban-style task system. In the task system, users create tasks and assign them to agents. The workspace and the artifacts are shared with colleagues, so the output is visible beyond the person who asked. To keep the uses apart, Rakuten relied on one product feature. Yusuke Kaji, its General Manager of AI for Business, said that Managed Agents supports multiple environments, which let Rakuten create a separate workspace for each use case.